**Q: I have September 14, 2026 written down as the launch date for Claude for Financial Advisors. Is that right, and could advisors get it that same day?**

Yes on both counts. Anthropic's article announcing Claude for Financial Advisors was originally published on September 14, 2026, and it stated that the advisor plugin was available that day. The product is a suite of connectors and workflow skills for advisors' research, prep and documentation tasks. Connectors let Claude access custodians, asset managers and wealth technology providers, while skills use that information for specific jobs such as meeting prep. Anthropic later updated the article to include additional connectors from its partners, so the updated version lists more connectors than the version published on September 14.